Devon owns an auto repair shop and talks the way he works. On Wednesday he types, "why is payroll so high this week," and wonders whether he needs some special command to get a useful answer.

He doesn't. Anthropic's small-business plugin includes a skill named payroll-prep that is meant to be used whenever payroll comes up at all. Its listed example requests include "run payroll," "payroll is due," "check the timecards," "did everyone clock out," "how many hours did the crew put in," "why is payroll so high this week" and "I need to pay the guys Friday." Devon's question is on that list word for word.

If his worry is whether payroll will clear at all, the order changes slightly. The payroll-prep skill is meant to follow the plugin's cash-flow-snapshot skill in that case.